Proposal-builder's pricing method, from Anthropic's small-business plugin, covers offering a customer several options. It says two or three tiers work well when the customer's budget is unclear, and that more than three is paralysis. The proposal should anchor on the recommended option, identify it and give the reason in one line. An option the owner would not actually want to do is never presented, because a cheap tier that produces a bad outcome damages the owner when the customer picks it.